**How do I see which users belong to a given Zoom cobrowse session?**

Add `/users` to the path of the session. In the Zoom Cobrowse SDK API, the endpoint that lists a session's users is:

```
GET /cobrowsesdk/sessions/{sessionId}/users
```

Put the session's ID in place of `{sessionId}`. The summary for this operation is "List session users", and its operation ID is `Listsessionusers`. It is a different operation from `GET /cobrowsesdk/sessions/{sessionId}`, which gets the session's details under the ID `Getasession`. The partner-built Zoom plugin in Anthropic's knowledge-work-plugins repository includes both in its Cobrowse SDK API reference, among the four operations tagged Sessions.